**My error ends with ``but no `web_search` tool was provided``. Do I really have to resend tools on the follow-up?**

*I trimmed the `tools` array on the second Claude API request, figuring that Claude had already made the call.*

Yes, resend them. The call was made, but a server tool whose `server_tool_use` or `mcp_tool_use` block has no result block is still waiting to run. When the error `was found without a corresponding ... block` ends with ``but no `<name>` tool was provided``, where `<name>` is the tool's name, the request no longer defines that tool. The ending `is not available after the last message` means the same thing.

Send the same `tools` array as before. For an MCP tool, also send the same `mcp_servers`.